**To filter repeats after a reconnect to Claude Managed Agents, I was going to hash each message's text in Go. Is there something simpler?**

Use the event's `ID` field as the key, and no hashing is needed. Fill a `map[string]struct{}` with the IDs from the session's listed history, then check each live event from the stream against it:

```go
seenEventIDs := map[string]struct{}{}
for history.Next() { // history from client.Beta.Sessions.Events.ListAutoPaging
    seenEventIDs[history.Current().ID] = struct{}{}
}

for stream.Next() { // stream from client.Beta.Sessions.Events.StreamEvents
    event := stream.Current()
    if _, seen := seenEventIDs[event.ID]; seen {
        continue
    }
    seenEventIDs[event.ID] = struct{}{}
    // handle event
}
```

A live event whose ID is already present gets skipped. A new one has its ID recorded before it is handled, so the map keeps growing as you tail.